**Side by side: the two endpoints of Claude's legacy Usage and Cost API**

Claude Console organizations can read two reports through this legacy API. They share a paging mechanism but cover different activity.

| | Usage report | Cost report |
| --- | --- | --- |
| Path | `/v1/organizations/usage_report/messages` | `/v1/organizations/cost_report` |
| Measures | Tokens and server tool usage such as web search | Service-level spending in USD on token usage, web search and code execution |
| Bucket widths | `1m`, `1h`, `1d` | `1d` only |
| Code execution | Not included | Listed under `Code Execution Usage` in the description field |
| Priority Tier | Appears as `priority` in `service_tier` | Not included |
| Paging | `has_more` and `next_page` | `has_more` and `next_page` |

The code execution and Priority Tier rows mirror each other. Code execution is visible only on the cost side. A request with `group_by[]=description` brings it out, and the same grouping adds parsed fields such as `model` and `inference_geo` to the response. Priority Tier is visible only on the usage side, where a client can filter or group by `service_tier`. Its costs are left out of the cost report because Priority Tier follows a different billing model.

A bucket is the fixed time interval over which data is aggregated. Since the cost report has daily buckets alone, a UTC day becomes available once it is over, and the latest day in a response may still be missing some charges.

Whichever endpoint a client calls, a large result arrives in pages. While `has_more` is `true`, the client sends another request carrying the newest `next_page` value, and it stops when `has_more` is `false`.